**After a classic project gets upgraded, can my tagging job keep using the stored `claude_proj_` ID?**

*We keep a table mapping project IDs to cost codes, and a team just moved to the new projects experience.*

Don't rely on the stored ID to cover new work. Once a classic claude.ai project (one that bundles chats) is upgraded to the new projects experience, new work runs in the upgraded project, and that project has its own ID. Projects in the new experience use IDs starting with `chan_`, found in the claude.ai URL after `/project/`. An integration built on the Admin API for Claude Enterprise project tags (beta) needs to plan for this: add the new ID to your table and read that project's tags to confirm it carries the values you expect.